The README of the Browser Toolset Quickstart (anthropics/claude-quickstarts) carries a warning: "The pages the model visits affect what it does next." It therefore tells developers to run the quickstart against a throwaway browser profile inside a sandbox with egress controls, and not against their everyday browser. Before the quickstart is pointed at anything else, the README asks them to read "Running a browser toolset safely", found in `browser-toolset.md` in the anthropic-sdk-python or anthropic-sdk-typescript repository.